**Q: I believe the sweep is incremental, only reading files newer than the last run. Correct?**

Correct, apart from the first run. The policy-monitor skill in Anthropic's claude-for-legal privacy-legal plugin reads the **Last policy sweep** date under `## Outputs` in its config and scans output files dated after it. With no recorded date, it scans everything and notes "First sweep — scanning all outputs." If the folder is empty or has nothing new, it reports that there are no new outputs since the last sweep date. After completing the sweep, it sets **Last policy sweep** to today's date in this file:

```
~/.claude/plugins/config/claude-for-legal/privacy-legal/CLAUDE.md
```